Contract review, drafting and everyday document work are the areas in which in-house legal teams and law firms are using Claude Cowork, according to Anthropic. Lawyers who want to see that usage can watch it in a session that Anthropic offers on demand, with its Legal Counsel Mark Pike among the speakers. The webinar is titled "Claude for Legal teams".